Giving Claude in Slack write access to one more GitHub repository, say `acme/web`, means resending the Claude Tag Bundle's full write access list, because a sent list replaces the stored one. Include each existing entry plus the addition, and the reply returns the write access and read-only lists together. With the beta Claude Tag API, for Claude Enterprise organizations only, the Python method is `update`:

```python
result = client.beta.organization.claude_tag.bundles.repositories.update(
    "capp_011CZkZjLP1cWxj5EtMmdgbq",
    repositories=["acme-labs/*", "acme/api", "acme/web"],
)

for repository in result.repositories:
    print(repository)
```